Priya is writing a small typed client that pulls her company's Claude spending into an internal warehouse, and she needs to know which keys to expect at the top of the JSON and which headers to send. Her organization is on a Claude Enterprise plan, so the legacy cost report, `GET /v1/organizations/analytics/cost_report`, is available to her with an API key that has the `read:analytics` scope. The `anthropic-version` header is optional.

Her response type needs five top-level fields: `data` (the array of time buckets), `data_refreshed_at` (a string or null), `has_more` (a boolean), `next_page` (a string or null) and `organization_id`.

```bash
curl -G https://api.anthropic.com/v1/organizations/analytics/cost_report \
    -H 'anthropic-version: 2026-10-21' \
    -H "Authorization: Bearer $ANTHROPIC_API_KEY" \
    -d 'starting_at=2026-09-01T00:00:00Z'
```

If her client is a new integration, she should use `GET /v1/organizations/analytics/cost` in the Usage and Cost Analytics API instead.